A hook in Claude Code runs something automatically at a given point in Claude Code's lifecycle, such as after every file edit. The thing it runs can take five forms: a shell command, an HTTP request, an MCP tool call, a prompt to a model, or a subagent. Hooks can be defined in the `hooks` object of `settings.json`, and a plugin can also ship them as one of its components.